**Output styles in Claude Code: deprecated, then restored**

Output styles were deprecated in Claude Code 2.0.30 on October 30, 2025. Users were told to review options in `/output-style` and to use --system-prompt-file, --system-prompt, --append-system-prompt, CLAUDE.md or plugins instead. The deprecation lasted five days. Version 2.0.32, released on November 4, 2025, un-deprecated output styles based on community feedback.